Whether a Claude API request for sandboxed code execution comes with a beta header depends on the tool version in the request. For `code_execution_20250825`, `code_execution_20260120` and `code_execution_20260521`, the current versions that give Claude Bash commands and file operations, none is required. An older integration may still carry one, because the Python-only legacy tool type `code_execution_20250522` was paired with a beta header. That header's value is `code-execution-2025-05-22`.